A platform engineer named Tomás has a sorting problem. His notes for Claude are a mix of company-wide rules, conventions for one repository, and his own preferences, and he is looking for a tool that treats memory files as layers instead of one flat pile.

The Claude Md Composer plugin in the Claude marketplace works with CLAUDE.md memory files across a 4-level hierarchy. Its listing gives the levels in this order: enterprise → project → user → local. Keeping files organized across those four levels is one of the plugin's stated goals, alongside keeping them scannable and token-lean. Because the hierarchy runs from enterprise first, through project and user, to local last, Tomás has four named levels to think in when the plugin audits, composes, or refactors his CLAUDE.md files.